`session.outcome_evaluations` lists a session's outcome evaluations in the Anthropic Python SDK for Claude Managed Agents (beta). An outcome is an end result graded against a rubric. Retrieve the session, then loop over the entries and read `outcome_id` and `result` from each:

```python
session = client.beta.sessions.retrieve(session.id)

for outcome in session.outcome_evaluations:
    print(f"{outcome.outcome_id}: {outcome.result}")
    # outc_01a...: satisfied
```

Here `client` is an `Anthropic()` instance. Before an evaluation completes, `result` is `pending`, `running` or `evaluating`.